**Interview practice: Claude Platform limit questions for a platform engineer**

*"A team wants its workspace limit set above the organization's limit so that it gets more throughput. Will that work?"*

No. Spend and rate limits on a Claude API workspace exist to protect against overuse, and they can't increase the organization's limits. More total capacity requires a request for higher limits.

*"We cap one workspace at 1,500,000 of our 2,000,000 input tokens per minute for a model. Are the others stuck at 500,000?"*

They are left 500,000 plus anything the capped workspace isn't using. At a draw of 1,000,000, the others have 1,000,000. At a draw of 0, they have the entire 2,000,000.

*"That capped workspace exceeds its per-minute token limit. What does its client see in `anthropic-ratelimit-tokens-limit`?"*

It sees the workspace's value. That header, `anthropic-ratelimit-tokens-remaining` (rounded to the nearest thousand) and `anthropic-ratelimit-tokens-reset` (an RFC 3339 time) all describe the most restrictive limit currently in effect. Without applicable workspace limits, they describe total tokens, input and output added together.

*"Could we set the same cap on Claude Platform on AWS?"*

Per-workspace rate limits aren't configurable there. The default workspace also can't be given a spend limit on Claude Platform on AWS, and the same holds on Claude Models on Google Cloud (Anthropic managed).

*"How does a Claude Platform on AWS customer get more capacity?"*

On the Claude Console's Rate limits page, the control is **Request higher limits** rather than **Request tier increase**, and it handles both rate limits and the spend cap. A complete answer names the permissions: the Claude Console Admin role, plus the `CreateAccountRateLimitIncreaseRequest` and `ListAccountRateLimitIncreaseRequests` IAM actions.